A Claude Code session launched directly inside a linked worktree produces copies that begin elsewhere: in the repository's main working tree, provided it has one. Such a copy is still expected to create its own worktree for code changes unless it edits in place, yet it isn't told to branch from your branch. The words `runs in the origin tree` close the confirmation line. This is how `/fork` places background copies, shown in agent view (research preview), in that situation.